`Client` and `StdioClientTransport`, both from `@modelcontextprotocol/sdk`, create the connection to a local Model Context Protocol (MCP) server that is used alongside the Anthropic TypeScript SDK's beta MCP helpers. The transport takes a `command` and `args`, the client takes a `name` and `version`, and `connect` joins them:

```typescript
import { Client } from "@modelcontextprotocol/sdk/client/index.js";
import { StdioClientTransport } from "@modelcontextprotocol/sdk/client/stdio.js";

const mcpClient = new Client({ name: "my-client", version: "1.0.0" });
await mcpClient.connect(new StdioClientTransport({ command: "mcp-server", args: [] }));
```